**Could Claude, inside the code execution sandbox, fetch a dataset from a URL with curl or grab a missing package?**

No to both. Every operation of Claude's code execution tool, whether a Bash command or a file edit, runs in a secure, sandboxed container that has no internet access. A `curl` to an outside URL has no network to reach, and packages can't be downloaded at runtime, so Claude is limited to the libraries that come pre-installed in the container.

Plan the task around those libraries. For data, bring the file in yourself: upload it with the Files API and reference its ID in your message through a `container_upload` content block, with the code execution tool included in the same Messages API request.